Every Friday, an operations analyst at a logistics company copies down which login groups get which seat level, then compares the list with last week's by eye. He would like a before-and-after view of each edit instead.

In the Compliance API, the activity `org_sso_seat_tier_mappings_updated` is recorded when an organization's SSO seat tier mappings are updated. It appears in the feed at `GET /v1/compliance/activities` and carries both sides of the edit: `current_mappings` holds the identity provider group to seat tier mappings after the change, and `previous_mappings` holds the mappings before it.

```
GET /v1/compliance/activities?activity_types[]=org_sso_seat_tier_mappings_updated
```

Comparing the two arrays replaces his weekly notes. Both are optional and nullable, so the comparison code has to cope with either one being missing or null.